**Identity provider rejects redirect URIs without a port. How does terminal login to self-hosted Claude Managed Agents work then?**

Pick a fixed port and use it on both sides. The usual redirect URI for terminal login, `http://127.0.0.1/callback`, contains no port. For a provider that insists on one, register a URI that includes it, such as `http://127.0.0.1:8123/callback`, on the native ("public") application.

Each developer then adds the corresponding flag to `cma-server-admin login`, the command that opens the provider's sign-in page and writes the `cma-server` profile for the `ant` CLI. For the URI above, that flag is `-listen 127.0.0.1:8123`. Port 8123 is an example, and the flag should match whichever port you registered.